# Questions about daily use of the Claude Code JetBrains plugin

**I clicked the Claude icon and got "command not found". What do I check?**
First run `claude --version` in a terminal to confirm that the Claude Code CLI is installed. Next, configure the Claude command path in the plugin settings. On WSL, use `wsl -d Ubuntu -- bash -lic "claude"` as the command, with your own distribution name in place of `Ubuntu`.

**Why are the integration features missing even though the plugin is installed?**
Start Claude Code from the project root directory, and make sure the IDE settings show the plugin as enabled. A complete IDE restart may have to be repeated several times. Under JetBrains Remote Development, the plugin belongs on the remote host.

**What is the lock file in `~/.claude/ide/`?**
The plugin runs a local MCP server named `ide` that the CLI connects to. Each time the IDE starts, a fresh random auth token is generated and written to `~/.claude/ide/<port>.lock`. To connect, the CLI must send that token in the `X-Claude-Code-Ide-Authorization` header.

**Does the lock file move if I set `CLAUDE_CONFIG_DIR`?**
Yes. With that variable set, the file is written to `$CLAUDE_CONFIG_DIR/ide/` instead.

**I queued a message while Claude was busy, then highlighted different code. Which selection is sent?**
The message carries the editor selection you had when you pressed `Enter`. Whatever you select after that doesn't change the queued message.